When Claude needs to look something up in another system partway through a Claude Code task, the requirement is on-demand access to read or query that system. The connection that fits lets Claude send queries during the task or subscribe to the events that the system's server offers. In Claude Code, this is the role of a standard MCP server.